Restart order is fixed at the end of a dispatcher proxy or address change on Kubernetes, when self-hosted Claude Managed Agents is upgraded from 0.16.0 or earlier. The new settings must have applied. Each environment's dispatcher, which manages sandboxes, comes up next, and clients and your own workers follow. The dispatcher start is the same command in every environment apart from the namespace, shown here as `cma`:

```bash
kubectl -n cma scale deployment cma-dispatcher --replicas=1
```